**Last resort for sandbox code that may have survived the kill**

Other pods ending, their commands possibly running again, and every session on the node waiting for its repair or deletion: that is the price of the final option on self-hosted Claude Managed Agents with Kubernetes. Consider it only after you've killed a pod's processes, listed the sandbox pods again, and found the pod still `Terminating`; a matching name alone may be a new pod. When you can't afford to wait, the option is powering off the node's machine, with node deletion coming strictly after the power-off.